**We're writing a review rule for our team's Agent Skills. At what length does a supporting file need a contents list? Someone said 500 lines.**

The number is 100. Any reference file (a supporting file that `SKILL.md` links to) longer than 100 lines should have a table of contents at the top. The 500 figure belongs to a different guideline, which is to keep the body of `SKILL.md` under 500 lines. Placement at the top matters because Claude sometimes previews a file with a partial read, and a contents list at the start lets it see the full scope of the file even then. Knowing what is available, Claude can read the complete file or jump to the specific part that it needs.